Claude Opus 4.5 is the first Opus model on which the Claude API keeps thinking blocks from previous assistant turns by default, and later Opus models do the same. The default also holds for:

- Claude Sonnet 4.6 and later Sonnet models
- Claude Haiku 5.5
- Claude Fable 5.2, Claude Fable 5.1, and Claude Fable 5
- Claude Mythos 5.2, Claude Mythos 5.1, Claude Mythos 5, and Claude Mythos Preview

On all of these, the kept blocks count toward the context window like any other input tokens.